**The cost of shrinking a large Claude Code context**

Reducing an oversized context in Claude Code can be free or expensive, depending on whether you keep continuity. Carrying a summary forward requires reading everything being summarized, so a big conversation produces a big request when you run `/compact`. If you would rather have a fresh start and do not need the earlier conversation, the no-cost option is `/clear`.